**Decision guide: which scope forms exist for a Zoom archiving or recording endpoint?**

A Zoom granular OAuth scope can appear bare (the base form), with `:admin`, or with `:master`. Not every endpoint has all three. The answers here come from the granular scopes reference in the partner-built Zoom plugin in Anthropic's knowledge-work-plugins repository.

**Is it a typical Cloud Recording endpoint?** Expect the `cloud_recording` prefix and all three forms. "Get meeting recordings" (`cloud_recording:read:list_recording_files`) and "List all recordings" (`cloud_recording:read:list_user_recordings`) both follow this majority pattern.

**Does it involve a transcript?** Choose between base and `:admin`. The reference shows no `:master` form for `cloud_recording:read:meeting_transcript`, which gets a meeting transcript, or for `cloud_recording:delete:meeting_transcript`, which deletes a meeting or webinar transcript.

**Does it list an account's recordings?** No base form appears. The options are `cloud_recording:read:list_account_recordings:admin` and `cloud_recording:read:list_account_recordings:master`.

**Does it list archived files?** Again only suffixed forms are given: `archiving:read:list_archived_files:admin` and `archiving:read:list_archived_files:master`.

**Does it get a meeting's archived files or change auto-delete status?** Base or `:admin` applies, for `archiving:read:archived_files` and `archiving:update:archived_file_auto_delete_status` respectively.

**Is it one of the three admin-only archiving calls?** Each has a single listed scope:

- Archived file statistics: `archiving:read:archived_file_statistics:admin`
- Deleting a meeting's archived files: `archiving:delete:archived_files:admin`
- A meeting's archive token for local archiving: `meeting:read:local_archiving_token:admin`

The last of these begins with `meeting`, so a search for the `archiving:` prefix will miss it.